Sofia's colleague at another company raves about never having to pick a Claude model anymore. Sofia can't find the option in her own picker and asks her admin why.

There are a few possible reasons. Auto, the model router for Claude Enterprise, is opt-in, so an admin must enable it first. Members on Efficient mode don't have access to Auto at all. And at its beta launch on December 14, 2026, Auto was not yet available for some organizations, including those that use zero data retention, a HIPAA-ready configuration, or customer-managed encryption keys. Her admin can check whether Sofia is on Efficient mode and whether the organization uses one of those configurations. Anthropic's Help Center covers how to turn Auto on for organizations that can use it.